`UserProfileEfsProgram` is the object in the Claude platform's User Profiles API that gives a user profile's standing in Enterprise Frontier Safeguards. Under that program, Anthropic approves the entity the profile represents and may approve any of the program's features. The object has a map of features and a status:

```
features: map[UserProfileEfsFeature]
status: UserProfileProgramStatus
```

Each `UserProfileEfsFeature` is one feature of the program.